**Update before reporting**

Moving to the newest release is the step to take ahead of filing a vulnerability report. Security fixes land on the most recently released version, and no support branches are kept over the long term. This rule on supported versions comes from the security policy of the Claude Security plugin, the Claude Code vulnerability-scanning plugin in the anthropics/claude-plugins-official GitHub repository.